Low-confidence answers in a municipal help desk's ticket router go to a human, and the router judges confidence from per-token probabilities in the model's reply. It also records the service tier and backend fingerprint beside each decision. When the team tests `claude-opus-5-6` with the OpenAI Python SDK, all three values come back blank and every ticket lands in the human queue.

This is expected with Anthropic's OpenAI SDK compatibility layer, the way to call the Claude API from OpenAI client code for evaluation. In its responses, `logprobs`, `service_tier` and `system_fingerprint` are always empty. Request settings do not change that: the request fields `logprobs`, `top_logprobs` and `service_tier` are ignored.

For the trial, the router needs an escalation rule that does not depend on token probabilities. The two record columns can be skipped for Claude calls, with the fully supported `id` and `model` fields logged for each response.